The controller at a shipping brokerage emails all staff each quarter asking who forgot to put a department on their Claude work, and hardly anyone replies. A developer there would rather produce the names directly.

Chat and session tags in the Usage and Cost Analytics API help answer this. Start with the cost request that groups by `tags.claude_apps[cost_code]` and make two changes. Group by `actor` in place of the tag, and add a `claude_apps` filter with an empty value. In a URL, the filter reads:

```
tags[claude_apps][cost_code][]=
```

The brokerage's own tag key replaces `cost_code`, and `claude_apps` stays as written. The result shows who has usage with no tag value. Some cost has no value even for members who tag all their work, so appearing in it doesn't prove an oversight. These reports are in beta for eligible Claude Enterprise organizations.